**Where MCP pagination matters**

Pagination in the Model Context Protocol (MCP), which splits the results of a list operation into smaller chunks, helps in two settings according to the 2026-07-28 specification. It is especially important for connections to external services over the internet. Local integrations benefit as well, because paginating helps them avoid the performance issues that come with large data sets.